**Q: Does every Claude model have a paid speed tier? What's the setting, and what does it do to my bill?**

The feature is fast mode, and the models to set it on are Claude Fable 5.2 and Claude Opus 5.5. The setting is:

```
speed: "fast"
```

It delivers up to 2.5x higher output tokens per second and costs twice the standard token prices. The 2.5x figure is an upper bound on output speed, so plan for "up to" that number.

Decide on the speed before a conversation begins. Switching it mid-conversation misses the prompt cache, so that request doesn't get a cache hit on the earlier context.